**star_salmon and hisat2 in the nextflow-development skill**

star_salmon is the aligner that the nextflow-development skill recommends for the nf-core rnaseq pipeline, which analyzes RNA-seq data for gene expression. The skill gives hisat2 as the alternative for low memory. The aligner is one of the pipeline-specific options that Claude confirms with the user before running. The skill is included in the bio-research plugin in Anthropic's knowledge-work-plugins repository.